The create-viz skill of Anthropic's Data Analyst plugin (knowledge-work-plugins repository) includes a table that Claude uses to recommend a chart when the user hasn't chosen one. Among its entries, a distribution of values gets a histogram or box plot, and correlation between two variables gets a scatter plot. A two-variable comparison over time is shown with a dual-axis line or grouped bar chart. Geographic data is assigned a choropleth map, a flow or process a Sankey diagram, and a matrix of relationships a heatmap.